`/review-commerce-agent` is one of the four commands in commerce-builder, a Claude Code plugin from the GitHub repository anthropics/commerce-agents. It takes a shopping agent or merchant agent that the user already runs or is building, maps how that agent works, compares the map row by row with the `anthropics/commerce-agents` reference implementation, and converts the rows the user picks. The command is intended for an existing commerce agent, assistant or chatbot that is to be reviewed, or whose latency, cost, UI or safety is to be brought in line. It is not the command for starting a new agent.